**Q: Short version, please: when does the `claude-api` skill switch itself on, and when does it stay out?**

It activates automatically in three cases:

1. Your code imports an Anthropic SDK: `anthropic` in Python, or `@anthropic-ai/sdk` in TypeScript/JavaScript.
2. You ask Claude to build, debug, or optimize something with the Claude API, an Anthropic SDK, or Claude Managed Agents (beta).
3. You add, modify, or tune a model reference or a Claude feature in a file: prompt caching, adaptive thinking, compaction, tool use, batch, files, citations, or memory.

The skill, an Agent Skill holding Claude API reference material, stays inactive for general programming tasks, ML/data-science work, and code that imports other AI SDKs, such as OpenAI.